The `device-system-document` holds hardware and firmware details in the Allotrope Simple Model (ASM). The Field Classification Guide of the instrument-data-to-allotrope skill in Anthropic's bio-research plugin gives the rule: a value goes there if it describes the physical instrument and doesn't change between runs. Its fields are `model-number` for the instrument name (such as "Vi-CELL BLU"), `equipment-serial-number` for the serial number, `product-manufacturer` for the manufacturer, `firmware-version`, `device-identifier` for the device ID, and `brand-name`.